# Interview question: control flow for a Claude agent with two calendar tools

**Question.** You are using the Anthropic Python SDK with `claude-opus-5-6`. The `tools` array holds `create_calendar_event` and `list_calendar_events`. The second is described as "List all calendar events on a given date." and requires one argument, `date`, a `string` with format `date`. A user asks for a planning session that avoids conflicts on a given day. How would you structure the program?

**A weak answer.** "Send a request, run the tool that comes back, send one follow-up and print it." This hardcodes a single tool call.

**A strong answer** covers three points.

*Repetition.* The listing tool sits beside the creation tool so that Claude can inspect the schedule before booking, which makes more than one call plausible. Whenever that is so, write an agentic loop, meaning code that keeps running requested tools and returning results. Depending on how `claude-opus-5-6` splits up the work, the loop body might execute once or several times, and the program handles either case without knowing ahead of time.

*Width.* Claude asks for a tool with a `tool_use` block in `response.content`. With a second tool available, `claude-opus-5-6` might issue independent calls together, so a response can hold several such blocks. The loop has to visit each of them, since reading only the first leaves the others unprocessed.

*Termination.* The loop header is `while response.stop_reason == "tool_use":`. It falls through when Claude has finished asking for tools, and the code then scans the last response for its text block:

```python
final_text = next(block for block in response.content if block.type == "text")
print(final_text.text)
```

In Anthropic's tool-using agent tutorial, the sample output of this step reports an existing meeting from 2pm to 3pm and a planning session booked for 10am to 11am.